A volunteer who maintains the video site for a community center has Spanish-speaking attendees who would like to read captions in their own language, and they also want a way to switch that off again. With the Zoom Video SDK for Web, one method on the transcription client handles both cases, as the Zoom plugin for Claude shows in its transcription guide.

Passing a `LiveTranscriptionLanguage` value (imported from `@zoom/videosdk`) to `setTranslationLanguage` translates transcriptions into that language. Calling the same method with no argument disables translation:

```javascript
// Translate transcriptions to another language
await transcriptionClient.setTranslationLanguage(
  LiveTranscriptionLanguage.Spanish
);

// Disable translation
await transcriptionClient.setTranslationLanguage(); // No argument
```

His "off" switch therefore makes the empty call, and his "Spanish" option passes `LiveTranscriptionLanguage.Spanish`.